Kristy Crabtree, Global Lead of Technology for Programs at the International Rescue Committee (IRC), offered advice to organizations trying to figure out where to start with AI. "There's not a perfect place to start," she told Anthropic. Her recommendation was to pick something that is easy to measure, or something where it is easy to know whether it is working well or not. She gave the advice in a Q&A about the IRC's pilot in Burkina Faso, which used Claude to build offline dashboards from frontline health data.